**Two identifiers for one library: `anthropic-ai/sdk` and `anthropics/anthropic-sdk-php`**

`anthropic-ai/sdk` and `anthropics/anthropic-sdk-php` both refer to the Anthropic PHP SDK for the Claude API, on different sites. The first is the package name on Packagist, the one given to Composer. The second names the repository on GitHub. Both halves differ: the prefix is `anthropic-ai` on Packagist and `anthropics` on GitHub.

```bash
composer require "anthropic-ai/sdk" "guzzlehttp/guzzle:^7"
```